Teams that know Idira under its former name, CyberArk, can find a SPIFFE implementation in its Secrets Manager product: Secure Workload Access, or SWA. SWA assigns each workload a SPIFFE ID and places that ID in a JSON Web Token with a short life. A workload exchanges this token for an Anthropic access token to call the Claude API. The token's name is JWT-SVID, with SVID short for SPIFFE Verifiable Identity Document.